Three attempts in total is what a persistently failing Claude API request gets from the Anthropic Go SDK by default: the original try plus two retries, as long as the error is a retryable one. A developer who writes a retry loop of their own and wants the SDK to stop retrying, or who wants a different number of retries, changes the count with `option.WithMaxRetries(n)` from the `github.com/anthropics/anthropic-sdk-go/v2/option` package. A value of `0` disables them.

```go
// No SDK retries for requests from this client
client := anthropic.NewClient(option.WithMaxRetries(0))
```